**Code review: empty, unset and truncated fields in Compliance API activities**

This Python function summarizes activities from the Claude Compliance API (`GET /v1/compliance/activities`) about agent proxy rules, which govern a session's outbound requests, and about Claude Code agents' Slack access.

```python
def summarize(a, known_hosts):
    t = a["type"]
    if t == "ccr_agent_proxy_rule_created":
        return len(a.get("ports", [])), a["route_to_destination_id"]
    if t == "ccr_agent_proxy_rule_updated":
        known_hosts[a["rule_id"]] += a.get("hosts", [])
    if t == "ccr_agent_proxy_rule_deleted":
        if not a["deleted_with_profile"] and not a.get("cascade_trigger_credential_id"):
            return "direct delete"
    if t == "ccr_agent_slack_access_scope_deleted":
        return a["slack_channel_id"] or "unknown channel"
```

1. **Port count.** `ports` contains no more than 100 TCP ports. When `ports_truncated` is true the rule has more, so the length is only a lower bound.
2. **Reroute target.** `route_to_destination_id` (like "apd_01HX...") is the configured destination that gets allowed requests instead of the host they name. It is optional and unset for rules that reroute nothing, so use `.get()`.
3. **Host merging.** Appending is wrong, because an update replaces all that the rule matches and does. Overwrite the stored list, and flag it as partial when `hosts_truncated` reports more than the 100 included patterns. Compare hosts in canonical form: lowercase, with internationalized names ASCII-encoded.
4. **Deletion label.** With both cause fields unset, the deletion was either a direct DeleteAgentProxyRule call or a provisioning-link reject (RejectAgentProxyProvisionedCredential). Look for a CcrAgentProxyProvisioningCredentialRejected activity with the same `rule_id` in the same batch before choosing a label.
5. **Slack revocation.** This activity means an agent lost access to an additional channel. An empty `slack_channel_id` is not unknown: the revoked grant covered the whole workspace, and created scopes and bindings use the same convention. Report `agent_id` and `slack_team_id` as well.